# Worked example: tracing one `get_forecast` call in a TypeScript MCP server

Suppose a client calls `get_forecast` on an MCP weather server written with the TypeScript MCP SDK, passing latitude `38.581572` and longitude `-121.4944`. The tool was added with `server.registerTool(name, config, handler)`: the name is `"get_forecast"`, the config holds `title`, `annotations`, `description`, `inputSchema` and `outputSchema`, and the handler is `async ({ latitude, longitude }) => { ... }`. The handler begins like this, where `makeNWSRequest` is the server's helper for calling the NWS API, an outside weather service at `NWS_API_BASE`:

```typescript
const pointsUrl = `${NWS_API_BASE}/points/${latitude.toFixed(4)},${longitude.toFixed(4)}`;
const pointsData = await makeNWSRequest<PointsResponse>(pointsUrl);

const forecastUrl = pointsData?.properties?.forecast;
if (!forecastUrl) {
  throw new Error("Unable to fetch forecast data for this location.");
}

const forecastData = await makeNWSRequest<ForecastResponse>(forecastUrl);
if (!forecastData) {
  throw new Error("Unable to fetch detailed forecast.");
}
```

1. `toFixed(4)` formats each coordinate to four decimal places, so the first request goes to a path ending in `/points/38.5816,-121.4944`.
2. That response supplies a forecast URL rather than the forecast itself.
3. A second request, to the forecast URL, retrieves the forecast periods.
4. The handler keeps the next 5 periods with `rawPeriods.slice(0, 5)` and drops the rest.

Now imagine that the second request fails. The handler throws `Unable to fetch detailed forecast.`, and the client gets a tool result flagged as an error. Because the failure arrives as a result, the model can read what went wrong. A missing forecast URL takes the same route with its own message, and so does an empty list of periods, which throws `No forecast periods available.`